**Reading more than 20 connector requests**

A call that lists a Claude Enterprise organization's requests from claude.ai's connector directory uses a page size of 20 unless told otherwise. The size can be set anywhere from 1 to 100 with the `limit` query parameter. Results arrive in the `data` array, alongside a `next_page` value that is either a string token or null. Passing that token back as `page` fetches the following page; the token is opaque. This is how List Connector Requests, in the Claude API's beta Connectors API, paginates.